Scam safety, photos and video calls are three of the subjects that one Claude marketplace plugin lists for a class aimed at older adults. The same listing adds store app deals, wallet passes, parking and transit apps, QR menus and phone basics. The plugin whose listing gives these eight hands-on class topics is Senior Digital Skills Class, made by Lex from SigmaStudioz.